A bookkeeper's automation consultant ran short jobs, each with a handful of screenshots. He assumed that deleting old images would always save money and asked whether to prune aggressively.

The README of Anthropic's computer-use-best-practices quickstart, in the claude-quickstarts repository, argues the opposite for this case: pruning is only worth it if it actually prevents a summarization, the server-side step that condenses a long conversation. Cache reads are much cheaper than uncached input, so carrying an already-cached screenshot for another turn costs almost nothing. Dropping it forces a re-cache of everything that followed it. By the README's estimate, the saving pays back only after that image would otherwise have been read on the order of ten more times; cache-read prices differ by model.

For short, screenshot-light tasks that never approach the summarization trigger, the cheapest setting is not to prune at all:

```
image_prune_strategy="none"
```